An operations lead at a publishing house likes friendly error messages. She has configured the company's LLM gateway to replace every provider failure with a short apology before it reaches Claude Desktop on 3P, and now she wonders whether editors would be better off without that rewrite.

For models with preserved thinking, they would. On these models the provider ties each thinking block to the content before it, and it can reject a request once that content has changed. The gateway must forward that rejection unchanged, meaning both the provider's status code and its error body. When the two reach the session intact, the session removes the earlier thinking blocks and retries, and the editor sees only Claude's reply.

To test error forwarding, she sends an oversized request through the gateway and confirms that the client receives the provider's own status code and error body.